**TypeScript driver for Claude's browser tool. Does it matter how I declare the actions on my class?**

It matters in two ways. The browser toolset is in beta in the TypeScript and Python SDKs, and a driver subclasses `BetaAbstractBrowserToolset20260801` and overrides members, the individual browser actions. First, declare each member as a regular class method. The TypeScript SDK finds members on the prototype, which is why arrow-function fields are the wrong form. Second, the member named `type` is spelled `type_` in your TypeScript class. Getting these right matters because the SDK sends any member that you don't implement to the API as disabled.